When Hana, an immunologist, asks an AI for experiment ideas, she gets suggestions that could come from any introductory textbook. When she explains her model system and assays, the answers improve, but the next session she types the whole explanation again.

AI Fluency for Scientists (beta), a course on Claude Academy, explains the symptom: AIs tend to give generic answers unless they have context about your work. Its part titled "Give AI the context and goals it needs" shows what an AI needs to know to be helpful and how to make that context persist between sessions. After finishing it, Hana would have an AI that already knows her research, her methods and her goals, along with five experiments to try with it.